The Claude Tag agent ID of a public Slack channel stops being exclusive to that channel once the channel is shared inside your Enterprise Grid. From then on, other sessions can use it, such as sessions in other public channels shared the same way. A Google Cloud rule pinned to that agent's subject, the token value ending in the agent ID, accepts tokens from all of those sessions.